A platform engineer at a logistics firm is about to let a Slack agent reach internal systems, and she wants to know what happens when something is half configured. Suppose she forgets to set one service's password.

Anthropic's Claude Tag Custom Gateway sample, in the GitHub repository anthropics/claude-tag-wif-gateway-sample, fails closed everywhere, meaning that a missing or bad piece leads to refusal. The gateway validates the Claude Tag identity token on each request and proxies calls to downstream services. No token, a bad token, an agent with no mapping, an unknown service, or a missing downstream credential all reject the request. Her forgotten credential therefore produces a rejection.

The error responses are generic and never echo token contents. The authorization log records a subject, the agent identifier in the token, only when the token verified.